An onboarding assistant for new engineers needs to answer questions about company repositories, and its author would like a separate Claude Haiku 5.5 helper to do the GitHub digging.

In Claude Managed Agents (beta), MCP servers belong to individual agents, so the server and its toolset go in the helper's definition. The lead then lists the helper as a subagent. With the Python SDK:

```python
research_agent = client.beta.agents.create(
    name="researcher",
    model="claude-haiku-5-5",
    mcp_servers=[
        {"type": "url", "name": "github", "url": "https://api.githubcopilot.com/mcp/"},
    ],
    tools=[{"type": "mcp_toolset", "mcp_server_name": "github"}],
)

lead_agent = client.beta.agents.create(
    name="lead",
    model="claude-opus-5-6",
    tools=[{"type": "agent_toolset_20260401"}],
    multiagent={
        "type": "multiagent_20261001",
        "subagents": {
            "type": "enabled",
            "predefined_agents": [{"type": "agent", "id": research_agent.id}],
        },
    },
)
```

Create the researcher first, since the lead needs its ID. The GitHub credential arrives later, through `vault_ids` at session creation. On Amazon Bedrock, `multiagent_20261001` is unavailable.